The reference material behind a garden centre's phone assistant has become a mess. Yuki, who maintains it, needs to add the new returns text and a web page, sort everything into folders, and clear out last year's leftovers, preferably many items at once.

For an assistant built with ElevenAgents, the ElevenLabs plugin for Claude lists six knowledge base tools, where "kb" abbreviates knowledge base. Three of them create things: `agents_create_kb_folder`, `agents_create_kb_text` and `agents_create_kb_url`, named for folders, text and URLs. One, `agents_delete_kb_document`, is named for deleting a document. The remaining two are bulk tools: `agents_bulk_move_knowledge_base` and `agents_bulk_delete_knowledge_base`.

Yuki's tasks line up with those names: text, URL and folder creation for the additions, bulk move for sorting, and bulk delete for the leftovers. She first signs in with ElevenLabs to connect her workspace to Claude.